A tool that receives full file contents benefits from unbuffered input in a streamed Claude API request, because the API otherwise holds a parameter until it is complete. The switch is set on the individual tool definition, as a sibling of `name`, `description` and `input_schema`. Its name is `eager_input_streaming`.

```json
{
  "name": "write_file",
  "description": "Write text to a file",
  "eager_input_streaming": true,
  "input_schema": {
    "type": "object",
    "properties": {
      "path": {"type": "string"},
      "contents": {"type": "string", "description": "Full file contents"}
    },
    "required": ["path", "contents"]
  }
}
```